**Q: Can the Clio plugin pull up whole court decisions in Claude, or am I right that it only finds search results?**

It goes further than search results. With the Clio plugin, Claude can search Clio Library for three kinds of material: case law, legislation and commentary. It can also read the full text of any decision or statute there. A lawyer could, for example, ask Claude to search for case law on a question and then have it read one of the resulting decisions in full. The plugin requires Clio Work, and the jurisdictions available depend on the user's plan.